A Claude API response whose stop reason is `tool_use` signals that the application has work to do: run the tool that was requested, append its output to the messages, and call `messages.create` again. In Python, the append step looks like this, with `tool_results` holding the collected `tool_result` objects:

```python
if response.stop_reason == "tool_use":
    messages.append({"role": "assistant", "content": response.content})
    # execute the requested tools and fill tool_results
    messages.append({"role": "user", "content": tool_results})
```

This request, execute and resend cycle, which begins with the query plus tool definitions, is traditional tool calling, the baseline against which Programmatic Tool Calling (PTC) is compared.